**Q: I thought the allowlist in Claude Desktop was the final word on which extensions our staff get. IT also pushes machine policies. Which wins?**

The machine policies win. Enterprise policy controls at the user-machine level override Claude Desktop's in-app controls for desktop extensions (one-click packages for local Model Context Protocol servers), and that applies to both the blocklist and the allowlist. If you want to manage extensions with an in-app control, have IT check two settings:

- `isDesktopExtensionEnabled`
- `isDesktopExtensionDirectoryEnabled`

Neither may be set to "false". Keeping them off that value is what allows the allowlist to populate the registry of available extensions.